The Prometheus rule `CMAScheduledRunsMissed` alerts you when a scheduled run on a self-hosted Claude Managed Agents server starts no session. It ships in `monitoring/prometheus-alerts.yaml` in your release's archive, and you send the server's metrics to Prometheus before loading it. After the alert fires, `deployment_id` in the server's log tells you which scheduled deployment (an agent run at set times) is affected. Skipped runs can be found in the same log by searching for `skipped a deployment's scheduled runs`.